The check step of `/math-proof:siege`, in Claude Code's math-proof plugin, runs the bookkeeping script ledger.py, written SCRIPT here:

```
SCRIPT check DIR {r} {CAP} {MIN_ROUNDS} {attempt}
```

DIR is the run directory, and the four numbers are the round, its query cap, the MIN_ROUNDS setting and the plan attempt. The script numbers the round's ledger lines, appends them to DIR/ledger.md and prints exactly one verdict line starting with WAVE, CONCLUDE, RETRY or TAIL. Output beginning `ERROR:` signals a malformed command: DIR has to come first as an absolute path, followed by the four numbers. Running the corrected command is not counted as a plan attempt.